For a weekend prototype, a furniture maker wires a Claude agent to her CNC router. The agent proposes a cut, she taps yes, and the machine starts. She wants to know the minimal sequence, and whether it is good enough for her workshop staff later.

With Claude Managed Agents, the cut is a custom tool run by her own program. After an approval, the simple order is: send the `user.tool_confirmation`, run the tool, then send its `user.custom_tool_result`.

The sequence has one weakness. If an interrupt closes the call while someone is still approving it, a client that does only these three things runs the call anyway, and a walnut slab gets cut for a job that was stopped. Before staff depend on it, the program should run the tool only after the server echoes its `allow` on the stream, since a closed call's confirmation gets no echo.